**Ironic question: can the release that fixes our preserved-thinking errors cause more of them?**

Yes, in conversations already underway. The Claude API's prefix check requires that what precedes a replayed `thinking` block, `system` and `tools` included, stays unchanged. Any release that alters `system` or `tools` is a change to every running conversation, and the fix that makes your code append-only can be such a release. Use the new `system` and `tools` in new conversations, and keep sending each running one the versions from its last successful request. Two things still reach running conversations: safety changes, appended as a `tool_removal` block or system message, and deletion of secrets, injected text or personal data, which also requires deleting all their thinking blocks.